The Modal connector for Claude operates within limits set when the user signs in. Everything Claude does through it is scoped to the Modal workspace and the environments that the user authorizes at that point. Usage that results from Claude's work through the connector is billed to that same authorized Modal workspace.